An art director keeps a folder of attractive sunset and café photos. He'd like to attach a few to an ad generation so the result picks up their mood.

The QuickDesign skill in the anthropics/claude-plugins-community repository warns against passing random pretty photos as "style references". Its guidance covers nano-banana-2 image edits and Seedance 2.0 R2V (reference-to-video), and its reason is that the model treats every reference as something to anchor on, not as inspiration. A photo given through `--reference-image` is read as content to match, whatever the sender intended.

The skill divides the work this way: "Use prompt text for vibe, references for pixel-accurate identity." In practice the director leaves the mood folder out, writes the atmosphere he wants into `--prompt`, and reserves the `--reference-image` flags for the presenter and the actual product, which the prompt cites by labels such as `@Image1` and `@Image2`.